**`tool_use.input`**

`tool_use.input` is a dictionary holding the arguments that Claude wants passed to your function. It belongs to the tool use block, the part of a Claude API response in which Claude requests a tool call. In Python, find the block by its type and then read the attribute:

```python
tool_use = next(b for b in response.content if b.type == "tool_use")
tool_use.input
```

Your application takes these input parameters and uses them when it executes the requested function.